**Our MCP config has a URL and a token for each server. What does the equivalent look like in Claude Managed Agents on Amazon Bedrock, and is there anything to watch?**

On Amazon Bedrock (beta), an MCP server is an Amazon Bedrock AgentCore Gateway, and the agent names it by Amazon Resource Name (ARN) instead of by URL. The gateway holds its tools' credentials, and it also sets the tool names. The session's IAM role and the gateway's own authorization control access to the tools.

Watch the tool list over time. The MCP toolset's permission policy also covers tools that the gateway adds later. Under `auto`, the default where it's available and no policy is set, those new tools can run without your approval. Under `always_ask`, each call waits for approval.